Imagine an approval screen where a reviewer accepts or rejects the tool calls that a permission policy says need confirmation in Claude Managed Agents (beta). For prebuilt and MCP tool calls, the screen can show the `evaluated_permission` field from `agent.tool_use` or `agent.mcp_tool_use`, plus `evaluation`, which is usually present. Whether the call targets an agent, MCP or custom tool, the reviewer's decision goes back to the session as a `user.tool_confirmation` event.